`code-reviewer` is the sample agent in Anthropic's create-cowork-plugin component schemas (anthropics/knowledge-work-plugins), and it shows the pattern of a plugin agent file. Each `<example>` block in its description holds a Context line, a user message, an assistant reply and a `<commentary>` explaining why the agent triggers. The Markdown body after the frontmatter sets out the agent's role, core responsibilities, process and output format.

```markdown
<example>
Context: User has just written a new module
user: "Can you do a deep review of this code?"
assistant: "I'll use the code-reviewer agent to provide a thorough analysis."
<commentary>
User explicitly requested a detailed review, which matches this agent's specialty.
</commentary>
</example>
```